A three-person startup making an accounting tool wants its agent's scripts to run on the startup's own machines. One founder has blocked out two weeks to write the process that waits for jobs, runs commands, and sends back results.

Much of that work already exists. In self-hosted sandboxes, a beta feature of Claude Managed Agents, this process is called an environment worker: it claims queued sessions, runs each tool call locally, and posts the result. Prebuilt workers ship in the `ant` CLI and in the Python, TypeScript, and Go SDKs. With the CLI, once the environment ID and environment key are exported, an always-on worker on Linux is one command:

```bash
ant beta:worker poll --workdir /workspace
```

Sandbox providers including Cloudflare, Daytona, and Modal publish their own platform guides too. The exception is Claude Models on Google Cloud (Anthropic managed), where you write your own worker.